A public library system's developer has finished the server half of a Claude-powered support agent. It takes a question about renewals or holds over HTTP and sends back an answer, yet patrons have no page where they could type anything.

Integrating Claude into a support workflow for real-time chat has two steps, and only the first, the API wrapper that turns the code into an HTTP service, is done. The second is to build a web interface: a user-friendly web UI for interacting with the Claude-powered agent. This is the part that patrons actually use. If the library also adopts streaming, where answers arrive progressively, this front end is set up to handle incoming chunks of text and to display each one as it arrives.